**Q: I handle agent payouts and also leave a lot of notes on deals. Does the BoldTrail BackOffice plugin for Claude have anything for commissions or for commenting?**

It lists tools for both. On its Claude marketplace page, BoldTrail BackOffice shows two commission tools, `apply_commission_plan` and `assign_commission_plan_to_user`. Keeping commissions moving is one of the uses that the listing gives for the plugin, along with tracking real estate transactions, sending documents for e-signature and keeping checklists moving. For notes, it shows two comment tools: `add_transaction_comment`, named for a transaction, and `add_transaction_task_comment`, named for a task on a transaction.